**We depend on Claude's text watermark. Can our sampling settings in the OpenAI SDK affect whether it's there?**

Yes, they can. When you call Claude through the OpenAI SDK compatibility layer, the sampling parameters `temperature` and `top_p` matter for the text watermark. If a request gives either one a value that differs from the Claude API's default, the generated text might come back without the watermark. Whether this happens depends on the model. Since you rely on the watermark, drop both parameters from your requests. Removing only one is not enough, because a non-default value in either field can have this effect.